**How do I tell which environment a Slack channel uses in Claude Tag?**

Open the channel's page from the **Channels** tab under **Claude's access** at `claude.ai/admin-settings/claude-tag`, go to its **Advanced** tab, and find **Environment** under **Sessions**. When a channel rule (a name pattern applied to matching channels) sets the environment, the line beneath reads "Currently", followed by the environment's name and the rule's pattern.

That line can mislead in two cases. In a Slack Connect channel, or in a channel where Claude runs with channel-only access because a guest is present, it can name the rule although sessions there don't use the rule's environment. If you just changed the rule, start a new thread, since running sessions keep their original environment.